# Decision guide: timing the `v1beta1` move for Claude Managed Agents sandboxes on GKE

GKE 1.37.2-gke.1325000 removes the `v1alpha1` Agent Sandbox API. Each `cma-sandboxes` Helm release, which runs the self-hosted sandboxes of one Claude Managed Agents environment, must reach `v1beta1` ahead of that version. Three decisions control the timing.

**Which maintenance exclusion do you need?** A maintenance exclusion stops GKE from upgrading the cluster before you are ready.

- On 1.35, which serves only `v1alpha1`: "no minor upgrades" is enough.
- On 1.36 at 1.36.3-gke.1767000 or later, where both versions are served: "no minor upgrades" is enough.
- On a 1.36 patch earlier than 1.36.3-gke.1767000: use "no upgrades".
- On 1.37: use "no upgrades".

The "no upgrades" exclusion lasts 90 days at most, so plan to finish inside it.

**When should the cluster go to 1.36.3-gke.1767000 or later?** Pick a time with few running sessions and make the upgrade yourself. According to Google's warning, sandboxes still on `v1alpha1` can stop working after it. Once `kubectl api-versions | grep agents.x-k8s.io` shows both versions, migrate without waiting.

**Should you hold the release on `v1alpha1`?** Left alone, the chart adopts `v1beta1` at any `helm install` or `helm upgrade` on a cluster that serves it, and the dispatcher (the `cma-dispatcher` Deployment) adopts it on start. To decide the moment yourself, put this in the settings file and run `helm upgrade` before the cluster serves both versions:

```yaml
gke:
  sandboxAPIVersion: v1alpha1
```

Take the setting out again in step 1 of the migration, the step that deletes the warm pool, upgrades the release and restarts the dispatcher.